Contacting a Clear Street representative is how a user gets AI connector access turned on for their Studio login. That step matters to anyone who wants to ask Claude about a Clear Street portfolio in plain language. A login with AI connector access enabled is the requirement for using the Clear Street Studio connector listed in the Claude marketplace.